Equal results at a fraction of the cost were what the model one tier below Claude Fable 5.1 delivered on a coding subset that Anthropic measured. It ran at default effort and still kept pace with Claude Fable 5.1. The finding is tied to that subset, where the two models each had little room left to improve. In other words, both largely saturated the workload, a condition under which paying for the higher tier on the Claude API bought no better result.